Elena administers AWS for a small game studio. An engineer forwards her a refusal from Claude Code: a `403` returned by Amazon Bedrock's Mantle endpoint, which Claude Code uses when `CLAUDE_CODE_USE_MANTLE` is set. Her first instinct is to open a support ticket about model access.

Reading the error text comes first. A Mantle `403` has two causes, and the message tells them apart by whether it names an IAM action, meaning a specific AWS permission. This one names an action beginning with `bedrock-mantle:`, so the engineer's IAM identity lacks that permission. Elena grants exactly the named action to that identity.

Had the message named no action while the credentials were valid, the problem would be that the AWS account lacks access to the requested model, which the AWS account team handles.